**Four fast tests of a Zoom Contact Center integration**

A quick way to test a Zoom Contact Center integration is to ask four questions. Do the app's context and status APIs give back valid values? When the agent moves between engagements, do engagement events fire? Can chat, video and scheduled callback each be started and ended one time with no stale state left over? For a web integration, is it free of CSP or domain allow-list blocks? These are the quick probes in the Contact Center runbook of the partner-built Zoom plugin, in Anthropic's knowledge-work-plugins repository.